Every version in a Claude Managed Agents memory store on Amazon Bedrock marks one of three kinds of change to a memory: it was `created`, `modified` or `deleted`. Someone who wants to list only deletions, for example, can ask the beta List Memory Versions endpoint for that kind alone. The version field that holds the kind and the query parameter that filters on it share one name, `operation`.

```http
GET /anthropic/v1/memory_stores/{memory_store_id}/memory_versions?operation=deleted
```